Hiro writes documentation for a payroll product and has pasted the entire product manual into one Markdown file, with a long block of metadata at the top. A colleague will serve it from the company's MCP server so Claude can follow it.

Serving it through the MCP Skills extension makes that file the skill's `SKILL.md`, and two size limits apply to it. The file can be at most 1 MB, and its frontmatter, the YAML header with fields such as `name` and `description`, can be at most 32 KiB measured as JSON.

Hiro trims the header and moves chapters into separate files that `SKILL.md` names with plain relative paths, such as `templates/form.md`. Each moved file must be listed in the skill's `resources`. He measures the frontmatter himself, since Claude Code skips the 32 KiB check for a server added directly with `claude mcp add`.